Two engineers at a podcast production studio share instructions that help Claude assemble show notes. One works on Windows and sees no trouble. The other runs the same files on a Unix system, where the references to the helper script and the style guide produce errors.

Backslashes are the cause. In an Agent Skill on Claude Platform (a `SKILL.md` instruction file with any scripts and reference files bundled beside it), file paths should always use forward slashes, even when the author works on Windows. Unix-style paths work across all platforms, whereas Windows-style paths cause errors on Unix systems.

The engineers should replace every path written like this:

```text
scripts\helper.py
reference\guide.md
```

with this form:

```text
scripts/helper.py
reference/guide.md
```

One version of the Skill then serves both engineers, with no separate copy for each operating system.